A tabletop-game companion app still runs on Claude Opus 4.5. When players change the house rules mid-session, the app rebuilds the whole conversation history with new instructions. It also sends an old header related to the context window. The developer plans to apply only the Claude Opus 4.5 upgrade steps.

The extra steps for moving older Claude Opus models to Claude Fable 5.2 (`claude-fable-5-2`) are cumulative: every group that includes the current model applies. Claude Opus 4.5 falls under "4.7 or earlier", "4.6 or earlier" and "4.5 or earlier", so all three groups are needed.

The Claude Opus 4.7 or earlier group has two steps. Remove any context-window beta header from Messages API requests. Then stop rebuilding the history to update instructions, and send a mid-conversation system message instead, which is a system message placed partway through the conversation. The new house rules go there.